**Connecting Claude Code to a Pro, Max, or Ultra subscription**

Claude Code, the coding tool that runs Claude models in the terminal, links to an individual Pro, Max, or Ultra plan in three steps. The person confirms the subscription is active, installs Claude Code, and then, when prompted during setup or first use, signs in with the same credentials used for Claude. That sign-in attaches the plan. A person who is already logged in through Claude Console pay-as-you-go (PAYG) switches to the subscription plan by running this command inside Claude Code:

```
/login
```